An engineering manager has to justify an AI coding tool to her finance partner, but her best developer says his tickets take as long as they did before. She wonders whether the tool is doing anything. Brex's Hércules Gimenes, who is Software Engineering Lead on the Product AI team, described the same pattern with Claude Code, Anthropic's agentic coding solution, in an October 2025 Anthropic article. "I don't think I save time using Claude Code," he said. "I refine the problem itself much more." He explained how: "You can try three approaches for the same problem during the same amount of time, and after the third approach, you have a much clearer understanding and a much cleaner interface." By his account, the gain shows up in understanding and interface quality rather than in hours saved.